75% of ACV (the manual's computed vehicle value) is the default line for totaling a car in the desk_agent eval's invented Acme Insurance manual, replaced by the garaging state's figure, taken from the policy address, whenever that one is higher. Reaching or passing the line is measured with adjusted repair cost x 1.10, the supplement reserve, ignoring rental and salvage handling. A totaled car's vehicle amount is ACV, sales tax on ACV at the file's rate, and the title fee; a repairable one uses the adjusted repair cost. This is step 9.5, the total loss test, in Anthropic's claude-cookbooks.